**Q: We want our MCP tunnel on three VMs. I assume each machine has to be provisioned with its own token and certificates?**

It doesn't. With MCP Tunnels (private beta) on Docker Compose, the same tunnel token and certificates work across all replicas, so you copy the `mcp-gateway/` deployment directory to each host. The deployment starts with:

```shell
export TUNNEL_TOKEN=$(sudo cat tunnel-data/tunnel-token)
docker compose up -d
```

You can follow the startup with `docker compose logs -f`. Be aware of what the copied directory contains: its `tunnel-data/` subdirectory holds the private key of the certificate authority (`ca.key`) and the tunnel token (`tunnel-token`). Consider moving those two to secure storage.